**CondSCVI**

CondSCVI, short for conditional scVI, is the scvi-tools model that acts as the reference model for DestVI, the method that estimates cell type proportions per spot in spatial transcriptomics data. The scvi-tools skill in Anthropic's bio-research plugin lists it as "Required for DestVI workflow". In that workflow, CondSCVI is trained first, on the single-cell reference data, and DestVI is trained afterward on the spatial data using the trained CondSCVI model.